**Five mistaken beliefs about Access Transparency**

Anthropic's Access Transparency feature writes an `anthropic_access` activity to the Compliance API Activity Feed whenever Anthropic personnel manually view an organization's covered content. These five statements about it are wrong.

**"Staff can look for any reason, as long as it is logged."** Access happens only for safety review or incident response, and each human access occurs under a published reason code.

**"A safety classifier reading my prompt will show up as access."** Model serving, safety classifiers and abuse-detection pipelines handle content as part of normal operation and generate no `anthropic_access` events. Automated processing can initiate exactly one kind of event: `cmek_preserve`, a preservation record. CMEK stands for customer-managed encryption key.

**"It also audits my administrators."** Your organization's own activity is outside the feature. Your API calls, admin actions and Compliance API reads appear under the standard Activity Feed event types.

**"Every Claude product we pay for is included."** claude.ai Enterprise seats, Claude for Work, Cowork and Claude in Chrome are not covered. The consumer plans (Free, Pro, Max and Ultra) are not covered either.

**"It is a toggle that an admin flips on and off."** Enabling it for a whole organization begins with a request to your Anthropic account representative. Anthropic then confirms eligibility and enables it at the organization level, which covers all workspaces, and activities arrive through the Compliance API. Organizations with Enterprise Frontier Safeguards or Enterprise Data Controls don't need to make a request. In either case, there is no way to turn Access Transparency off in the Claude Console or through the API.